**Installing `uv` for the Python MCP server tutorial**

`uv` is the tool that the Model Context Protocol (MCP) Python server tutorial uses to set up the project and its environment, and it is installed first. The install command depends on the operating system. After running it, restart the terminal so that the `uv` command gets picked up.

macOS/Linux:

```bash
curl -LsSf https://astral.sh/uv/install.sh | sh
```

Windows:

```powershell
powershell -ExecutionPolicy ByPass -c "irm https://astral.sh/uv/install.ps1 | iex"
```